Every request in a single-profile Enterprise Frontier Safeguards (EFS) setup on Claude Platform sends a profile ID in the `anthropic-user-profile-id` header, so you need to know where to find that value. If the Claude Console produced or picked the profile for you, which happens when EFS is selected and you say **No** to its question about end users, the ID is available to copy in the Console itself. Look on the **User profiles** page.